**Q: How did Newfront end up looking at Claude in the first place? I'm curious what problem they started with.**

The starting point was a benefits chatbot. Anthropic's case study says that Newfront, an insurance platform, came to Claude while searching for the ideal AI to power that chatbot. The company had already compiled a set of twenty critical customer questions that existing AI models struggled to answer. Those questions fell into three areas: specific benefit plans, insurance terminology and complex coverage scenarios. Newfront then tested Claude against this set of twenty hard questions, and the result led it to expand Claude's role across its platform.